**Q: If I paste the product title into the alt text and the SEO title, the seo-ai-visibility skill will fail both of those fields, correct?**

A: Correct. The catalog refresh in that skill, part of Anthropic's Small Business plugin, scores both fields and rejects a copied title in each. Image alt text passes only when it is present on every image of the product and describes the image itself; the product title copied in does not count. The SEO title and description pass when they are present, unique, under the length limits and distinct from the product title. An SEO title identical to the product title therefore fails on distinctness, and a product with even one image lacking alt text fails the alt text check.